A museum's exhibit-label drafting tool, written in Java, needs a setting for how much work Claude puts into each label. The developer types a dot after `MessageCreateParams.builder()`, scrolls the editor's suggestions for something that controls this, and comes up empty.

The Claude API calls this setting effort, and the Java SDK nests it one level down. `MessageCreateParams.Builder` has no `.effort()` method. Effort lives in an `OutputConfig` object from `com.anthropic.models.messages`, and that object is handed to `.outputConfig(...)`:

```java
import com.anthropic.models.messages.MessageCreateParams;
import com.anthropic.models.messages.OutputConfig;

MessageCreateParams params = MessageCreateParams.builder()
    .model("claude-opus-5-6")
    .maxTokens(16000L)
    .outputConfig(OutputConfig.builder()
        .effort(OutputConfig.Effort.HIGH)
        .build())
    .addUserMessage("Draft a wall label for a bronze oil lamp.")
    .build();
```

`OutputConfig.Effort` has five constants to pick from: `LOW`, `MEDIUM`, `HIGH`, `XHIGH` and `MAX`. Changing the level for a different kind of label means changing that one constant.